An analyst at a logistics firm, Diego, builds an inventory of Claude models for his architecture review. His request comes back with 20 entries, and he suspects there are more. He tried guessing at a page number, which the endpoint's parameters don't include.

The Claude API's List Models endpoint (`GET /v1/models`) pages with cursors, which are object IDs marking a position in the list. Twenty is the default `limit`. Each response includes `last_id`, the last ID in its `data` list. Passing that value as the `after_id` query parameter returns the page immediately after that object:

```bash
curl "https://api.anthropic.com/v1/models?after_id=$LAST_ID" \
    -H 'anthropic-version: 2026-10-21' \
    -H "Authorization: Bearer $ANTHROPIC_API_KEY"
```

Here `$LAST_ID` holds the `last_id` from the previous response. The field can be null, so Diego's loop should check it before use.